**Reading titles and URLs from a web search (Python Agent SDK)**

Code that collects page titles and links from a search has to handle a mixed list, because each result item may be a string or a dict. The dict form holds a `tool_use_id` and a `content` list whose entries look like `{"title": str, "url": str}`. This list is the `results` key in the output of the `WebSearch` tool in the Claude Agent SDK for Python. Alongside it are `query` and `durationSeconds`, the latter a float measured in seconds.

```python
# output is the WebSearch output dict
for item in output["results"]:
    if isinstance(item, str):
        print(item)
    else:
        for entry in item["content"]:
            print(entry["title"], entry["url"])
```